**Will a `chan_` ID work in project lookups?**

*List projects gave me an ID starting with `chan_`. All my Compliance API code was written around `claude_proj_` IDs. Do I have to convert it or call something else?*

Pass it as is. A `chan_` ID belongs to a project in the new projects experience, where a project is one ongoing conversation coordinated by Claude, and a `claude_proj_` ID belongs to a classic project. Among the Compliance API's chat, file, and project endpoints for Claude Enterprise organizations, each one that reads a project by ID takes either form. For example, `GET /v1/compliance/apps/projects/{project_id}/attachments` works with both. If your own code checks for the `claude_proj_` prefix before calling, remove that check.